Rashid has just added a plugin to Claude for his barbershop, and nothing is linked yet. His Google listing, his Instagram, his TikTok and his Facebook Page all sit under separate logins, and he is unsure what to do first.

In the Windsor.ai for Local Business plugin from the Claude marketplace, the skill for this moment is `local-business-get-started`. Its job is to set up Windsor.ai for Local Business and get to a first answer. The setup includes signing in to the Windsor.ai MCP server, then connecting Google Business Profile locations and the business's social accounts, such as Instagram, TikTok and its Facebook Page. For Rashid, that means signing in, connecting the barbershop's Google Business Profile location, and linking the social accounts he uses.